**Safety Case review stays with us even if the customer brings storage, correct?** As the platform operator I figured my team would triage everything under Enterprise Frontier Safeguards.

Not in that arrangement. When a customer holds their own Enterprise Frontier Safeguards (EFS) bucket, the customer's team reviews that customer's Safety Cases. Their team can read them, and Safety Cases show part of the prompts and instructions that your platform put into the customer's traffic. The same team can read the bucket's Transcripts, the readable copies of prompts and responses that arrive for requests leading to a Safety Case. Assume that the customer's reviewers will see some of your wording. If your prompts must stay private from that customer, hold the bucket yourself instead.